# Worked example: one developer gets no server-managed settings

A Claude for Teams organization delivers policy through server-managed settings, which Claude Code fetches from `api.anthropic.com`. The policy reaches everyone except Priya.

**Step 1: check the credential.** Delivery needs a connection to `api.anthropic.com` plus a qualifying credential. Four kinds qualify: a Team or Enterprise OAuth login, an OAuth token in `CLAUDE_CODE_OAUTH_TOKEN`, a directly configured API key, or a `user_oauth` Anthropic profile. The profile needs Claude Code v2.1.257 or later and must not point `base_url` away from the Anthropic API. A key from an `apiKeyHelper` script or a Workload Identity Federation credential starts no fetch. Priya uses a Team login, so her credential is fine.

**Step 2: read the diagnostics.** She runs `claude doctor`; `/status` would report the same thing. It says the fetch was skipped and gives the cause: her shell exports a non-default `ANTHROPIC_BASE_URL`. An exported `CLAUDE_CODE_USE_*` provider variable has the same effect.

**Step 3: rule out admin-side overrides.** The Owner considers blanking the variable in the server-managed `env` block. That block travels through the very fetch being skipped, so it never arrives. An `env` block in endpoint-managed settings (policy deployed to the device) would change the session's provider selection, yet the fetch would remain skipped, because the eligibility check runs before managed `env` blocks apply.

**Step 4: fix it.** Priya can delete the export from her shell, or empty the variable in her user settings, which apply ahead of the eligibility check:

```json
{
  "env": {
    "ANTHROPIC_BASE_URL": ""
  }
}
```

An administrator who doesn't want enforcement to depend on users editing their shells should deliver the policy itself through endpoint-managed settings.